`addEvent(...)`, a method on `EventSendParams.builder()` in the Anthropic Java SDK, attaches a custom tool result to a request bound for a Claude Managed Agents session (beta). The event it receives is built with `BetaManagedAgentsUserCustomToolResultEventParams`, which holds the call's id and the tool's text output. The finished params go to `events().send` along with the session ID.

```java
var params = EventSendParams.builder()
    .addEvent(BetaManagedAgentsUserCustomToolResultEventParams.builder()
        .customToolUseId("sevt_abc123")
        .addTextContent("All 42 tests passed.")
        .build())
    .build();
client.beta().sessions().events().send(session.id(), params);
```

Look at the calling event's `evaluated_permission` before any of this. An `ask` must be confirmed before the tool runs, and a `deny` is never run or answered.